Lucía is preparing her team's tools for a remote MCP server that goes live next week. She wants its address saved in the MCP Inspector now, but she has seen that a URL given to the Inspector CLI normally means "connect to this", and the host does not answer yet.

With the `servers/add` method the meaning changes. The positional target, or the value of `--server-url`, describes the catalog entry being saved. It is not a server to connect to, so an offline host is no obstacle:

```bash
mcp-inspector --cli --server-url https://api.example.com/mcp --method servers/add --server my-server
```

A local command given positionally, such as `node build/index.js`, is likewise recorded rather than spawned. The catalog is the Inspector's list of named servers, and only the writable one (`--catalog`, `MCP_CATALOG_PATH`, or the default) accepts this write. `--config` is refused.